The `mtime` argument of `seedReadState(path, mtime)`, the TypeScript Agent SDK method (v0.2.83 or later) that marks a file as already read, is the file's modification time at the moment of the earlier read. It is given in whole milliseconds since the epoch. Claude Code skips the mark if the file on disk changed after that time. The promise resolves in both cases, so its resolution says nothing about whether the mark was made.

```typescript
// stat was taken when the file was originally read
const mtime = Math.floor(stat.mtimeMs);
await q.seedReadState(path, mtime); // q is the Query object
```